**I used to have the Claude Science desktop app. Where did it go, and is my old work gone?**

The standalone Claude Science desktop app has closed. Claude Science moved into Claude itself, and you now turn it on there instead of running a separate program. It takes the form of a set of plugins inside Claude.

If you worked in the old app, you can bring that work over: go to https://claude.ai/move-claude-science to add it to Claude. A migration FAQ is also available for former users of the app.